**Variants for `client_tool_results` and `server_tool_results`**

`client_tool_results` and `server_tool_results` are keys of `url_sources`, the parameter that governs which URLs the Claude API web fetch tool may fetch in the beta Messages endpoint. Each key takes one of four variants. `{"type": "all"}` lets every result contribute, and `{"type": "none"}` lets no result contribute. `{"type": "only", "tools": [...]}` limits contributions to the named tools' results, while `{"type": "except", "tools": [...]}` accepts every result but those of the named tools.

```json
"url_sources": {
  "client_tool_results": {"type": "all"},
  "server_tool_results": {"type": "none"}
}
```